A platform engineer scans an aging monolith, ends up with 45 findings, and watches the report file get created and then changed twice more. She asks why it was not written in one step.

The `report-spec.md` of the Claude Security plugin for Claude Code requires batches once a report holds more than twenty findings. One call carrying every finding can exceed the model's output limit, and a Write call cut off at that limit is refused whole.

The first Write to `CLAUDE-SECURITY-RESULTS.md` holds the opening paragraph, the Coverage part, the first twenty findings and the What was verified part. Each further twenty findings go in with Edit, inserted above this heading:

```markdown
## What was verified
```

For her 45 findings, that means one Write with twenty, an Edit with twenty more, and an Edit with the last five.